For a drone-mapping firm's debug viewer, a developer wants to color-code everything an agent run reports without listing every possible name by hand. A Claude Managed Agents (beta) session sends three kinds of events to report its state and the agent's progress: session events (for example `session.status_idle` and `session.error`), span events, and agent events (for example `agent.message`). Their type strings follow a `{domain}.{action}` convention, as do the events the application sends, such as `user.message`. The part before the dot can pick the color. In Python:

```python
with client.beta.sessions.events.stream(session.id) as stream:
    for event in stream:
        domain = event.type.split(".")[0]
        print(domain, event.type)
```

With this, `session.error` falls under `session` and `agent.message` falls under `agent`.